**Q: So I ran comment.py from Anthropic's docx skill, it finished, I opened the document and there's no comment anywhere. I assume the script failed to create it?**

A missing step explains this without any failure. With the docx skill in anthropics/skills, a comment exists once `scripts/comment.py` has written the comment files, but it is not visible until its markers are placed in the document. After writing the files, the script prints a snippet made of three elements: `<w:commentRangeStart>`, `<w:commentRangeEnd>` and `<w:commentReference>`. That snippet has to be added to `word/document.xml` so that the comment anchors to specific text.

When you know you will be placing markers, the skill prefers running the script against the unpacked directory, as in `python scripts/comment.py unpacked/ "Fees & expenses cap is too low"`.